**Once a memory store is archived, is it completely frozen?**

*I saw `platform_memory_store_archived` in our Compliance API feed. My understanding is that nothing in that store can be changed or removed anymore. Right?*

Not entirely. That activity type in `GET /v1/compliance/activities` means an agent memory store was archived, and archiving blocks two things: the store rejects new memory writes, and it can't be attached to new sessions. Deletion and redaction both stay permitted, so that content can still be scrubbed for privacy.

Redaction here means scrubbing the stored content of one historical version of a memory document while that version remains listed in the history. The feed records it as `platform_memory_version_redacted`.